**Will my users' API token end up in settings.json?**

*I thought everything a Claude Code plugin asks for gets written to `settings.json`. I don't want a token sitting there.*

Only non-sensitive values go there. Mark the `userConfig` option with `"sensitive": true` in `plugin.json` and two things change: the input is masked, and the value is kept in Claude Code's credential store instead of `settings.json`.

```json
{
  "userConfig": {
    "api_token": {
      "type": "string",
      "title": "API token",
      "description": "API authentication token",
      "sensitive": true
    }
  }
}
```

`userConfig` is the manifest key for values Claude Code prompts for when the plugin is enabled. A sensitive option also gets no row in the `/config` panel.